**Q: Is there a longer-lived option than the standard Claude API prompt cache, and what does it do to my bill?**

There are two lifetimes, both set through the `cache_control` marker that defines a cache breakpoint. Leaving out `ttl` gives the default five-minute time-to-live (TTL), and adding `"ttl": "1h"` stretches it to an hour:

```json
"cache_control": {"type": "ephemeral"}              // 5-minute TTL (default)
"cache_control": {"type": "ephemeral", "ttl": "1h"} // 1-hour TTL
```

The difference on the bill appears when an entry is written. A five-minute write costs 1.25× the model's base input price, whereas a one-hour write costs 2×. Note that `type` is `"ephemeral"` in both forms, so the `ttl` field alone selects the longer lifetime and its higher write price.